Every time a user leaves and re-enters one of Dmitri's Zoom-powered support rooms on Linux, his event handlers fire twice. He also has a deployment update scheduled for next week.

Both concerns fall under "Confirm Cleanup + Upgrade Posture" in the Video SDK Linux preflight runbook, a file in the Zoom plugin in Anthropic's knowledge-work-plugins repository. For cleanup in a Zoom Video SDK app, the runbook says to leave or end the session and release helper and client resources. It then says to "Remove listeners to avoid duplicate callbacks on rejoin," which matches Dmitri's symptom. A listener is code registered to receive SDK events, and a callback is the call it receives.

For next week's update, the runbook says to re-check SDK version compatibility before deployment updates. Dmitri adds resource release and listener removal to his exit path and puts the compatibility check ahead of the deployment.